**Under what circumstances does an old GitHub name get through Update Bundle Repositories in the Claude Tag API?**

In the Claude Tag API (beta, Claude Enterprise organizations only), a former name is normally refused. Exceptions arise when another repository or GitHub organization has taken that name and you're allowed to add it. The name is then accepted if:

- The request also carries the renamed repository's current name.
- The list holding the repository changed after the rename, so the Bundle already stores the new name.
- Two renames happened with no update to the stored name between them, and you send the middle name.
- The original repository was deleted or transferred.
- The entry is `owner/*`, and a different connected GitHub organization now has that name.

An accepted name grants access to whatever holds it now.